`limits.max_event_read_bytes` matters for very large sessions when self-hosted Claude Managed Agents is upgraded from 0.16.0 or earlier. If a session holds hundreds of megabytes of events, raise this limit past that size and add server memory. Otherwise, the session can end permanently. As a guide to size, 10,000 turns take about 140 MB.